An organization's RBAC Group order for Claude Code managed settings can hold only a limited number of groups. Once it is full, room has to be made by deleting some other group's settings, a step that also removes that group from `rbac_group_order`. The beta Claude Code Managed Settings API reports a full order as an HTTP 400 response with the error code `rbac_group_order_limit_exceeded`.